**Why a key-policy error appears when attaching a key on Claude Platform on AWS**

A request that attaches a customer-managed encryption key (CMEK) to a Workspace on Claude Platform on AWS returns an error if the key policy has a problem, because validation against that Workspace happens during attachment. No extra validation value exists there; the check relies on the Workspace's own encryption compartment identifier. A key policy that uses the compartment condition needs this identifier added ahead of the attach request. The identifier is the Workspace object's `compartment_id`, and the attaching field is `external_key_id`.